# Timeline: the clocks that govern Zoom OAuth credentials

Several failures in the OAuth token lifecycle guide of the partner-built Zoom plugin (part of Anthropic's knowledge-work-plugins GitHub repository) depend on timing. The entries below are ordered by time elapsed since a credential was issued.

**At the moment an authorization code arrives.** In User OAuth and Device Flow, Zoom issues a temporary authorization code that the app trades for an access token. The guide says to exchange it immediately in the callback. A code is good for one use only, so it should not be cached.

**Right after a token is obtained.** A "Token expired" error at this point has one listed cause, an incorrect server clock. The fix is to sync server time:

```bash
sudo ntpdate -s time.nist.gov
```

**Five minutes after the code is issued.** The authorization code expires. Exchanging it now produces error 4733, listed as "Invalid authorization code" and also seen as an "Invalid grant" failure. The same error appears earlier if the code was already used. In both cases the user must re-authorize.

**Ten seconds before an S2S token expires.** Access tokens last 1 hour, and S2S OAuth has no refresh token, so the app must request a new token. The guide recommends keeping the token in Redis with a TTL (time to live) of the lifetime minus 10 seconds, which drops the cached copy shortly before the token stops working:

```javascript
await redis.setex('zoom_token', expires_in - 10, access_token);
```

Until that point the app reuses the cached token, and the guide rejects requesting a fresh one on every API call.